**`yIndex` and `uvIndex` in `ConvertYUV420ToRGB`**

`ConvertYUV420ToRGB`, the example function in the partner-built Zoom plugin (Anthropic's knowledge-work-plugins repository) for converting Zoom Video SDK frames on Windows, computes two indexes for each pixel (x, y). `yIndex` is `y * width + x` and locates the Y sample. `uvIndex` is `(y / 2) * (width / 2) + (x / 2)` and locates both the U sample and the V sample in their own buffers.

```cpp
int yIndex = y * width + x;
int uvIndex = (y / 2) * (width / 2) + (x / 2);

int Y = (unsigned char)yBuffer[yIndex];
int U = (unsigned char)uBuffer[uvIndex];
int V = (unsigned char)vBuffer[uvIndex];
```